If a job rarely reaches a lever's threshold, the lever has little to act on. Anthropic's 20-issue triage agent, run on Claude Sonnet 5 on August 19, 2026, at $0.42 USD without a lever, showed two cases. No search result exceeded 2,000 characters, so the lever keyed to that size, the prune, made no rewrites. The 50,000-input-token mark triggered one pass late in each run for a 7% saving, which falls in the under-10% range counted as no change; that lever was compaction.